**I'm new to a regulatory affairs team and someone suggested the Rhizome AI plugin. What do people actually do with it?**

Rhizome AI's listing in the Claude Marketplace names four things that its customers use it for. They build regulatory strategies, they work to understand clinical expectations, they keep an eye on competitive intelligence ("competitive intel" in the listing's words), and they write and review HA-facing documents, meaning documents directed at a health authority such as the FDA or EMA. These uses are Rhizome's own description of its customers. The listing presents the product as an "AI Regulatory Coworker" whose answers are tied to more than 130 indexed health authority databases.